**Q: I came across something called "Bolta for Social Media checks" in the Claude plugin marketplace. What does it actually do?**

It is a plugin listed in the Claude plugin marketplace on claude.com, and its listing describes it as "Bolta's checks in words." According to that listing, Claude shows what will happen and then waits for your yes before doing anything in Bolta that is public, approved, turned down or final. So if a step in Bolta would fall into one of those four categories, the plugin's stated purpose is that you see the step described first and Claude holds off until you agree to it.